**Adjacent-pair diffing of Messages payloads**

Adjacent-pair diffing is a debugging method for prompt caching on the Claude API. Save the complete JSON body of several requests in a row, remove the `cache_control` markers, and compare request 1 with request 2, request 2 with request 3, and so on. A difference at the tail is normal, because a conversation gains a new turn each time. The overlap is what matters: the earlier prompt has to reappear byte for byte at the start of the later one. The first mismatch inside that overlap is the point where the cache was invalidated.